**Q: Hi! I'm setting up an endpoint for Anthropic's inference hooks, and the test traffic so far came from `160.79.104.x`. Can I allow only that block?**

One block isn't enough. Inference hook traffic from Anthropic can come from either of these outbound ranges:

```text
160.79.104.0/21
153.61.216.0/21
```

Seeing only the first range in testing doesn't rule out the second, so the allowlist has to include both. Webhooks, connectors and traffic to Git hosts use the same pair.

The second range is part of Anthropic's larger outbound range `153.61.208.0/20`, so a rule for that `/20` covers it too. Be careful about narrowing rules by traffic type, since Anthropic's mapping of traffic types to ranges doesn't cover every kind of traffic.